Outreach-composer, a skill in Anthropic's Small Business plugin, covers the case where a prospect offers no hook beyond category fit, meaning nothing specific to mention except being the right type of business. It tells Claude to write a shorter, plainly cold message and to say that it is cold. The skill holds that a fake-warm opener is worse than an honest cold one, because it reads as a mail merge and destroys credibility in the first line.